**HubSpot in the report-builder skill**

HubSpot is the connector that the report-builder skill in Anthropic's small-business plugin uses for pipeline and customer metrics. Deal counts by stage come from CRM deals search. Win rate and cycle time come from deals with close dates and outcomes. Weighted pipeline is deal value times stage probability. New contacts and lead sources come from contacts with a create date and source property, and deal owner performance comes from deals grouped by owner.